# Which Claude Compliance API endpoint answers your question about an organization?

The Organizations endpoints of the Claude Compliance API each answer a specific question. This guide matches four such questions to the GET request that fits. Names in braces are path parameters, placeholders that you replace with real identifiers.

**Do you want to know who belongs to the organization now?** Use the users endpoint. It lists an organization's current user members.

```
GET /v1/compliance/organizations/{org_uuid}/users
```

**Is your interest the members' personal preferences instead of the membership list?** Choose the user preferences endpoint, which lists the personal preferences of organization members. Keep in mind that this endpoint is in beta.

```
GET /v1/compliance/organizations/{org_uuid}/user_preferences
```

**Are you asking which permissions a particular Compliance Role has?** The permissions endpoint lists them. Its path needs two identifiers, `{org_uuid}` for the organization and `{role_id}` for the role.

```
GET /v1/compliance/organizations/{org_uuid}/roles/{role_id}/permissions
```

**Does the question concern security controls?** The security posture endpoint gets an organization's security controls along with their current results. Here the organization is identified by `{organization_id}`.

```
GET /v1/compliance/organizations/{organization_id}/security_posture
```

A quick way to choose is to name the subject of the question. Members point to `users` or `user_preferences`, a single Compliance Role's permissions point to `permissions`, and the organization's security controls point to `security_posture`.